`import httpx2 as httpx` is the simplest edit for code that builds HTTP objects for v1 of the Anthropic Python SDK. In v1, any custom client, transport, timeout or limits object passed to the SDK client must come from `httpx2`, the API-compatible fork that replaced `httpx`. With the import aliased, the remaining lines stay untouched. Using `import httpx2` and renaming the references also works.

```python
import httpx2 as httpx
from anthropic import Anthropic, DefaultHttpxClient

client = Anthropic(
    timeout=httpx.Timeout(60.0, connect=5.0),
    http_client=DefaultHttpxClient(
        proxy="http://my.proxy.example",
        transport=httpx.HTTPTransport(local_address="0.0.0.0"),
    ),
)
```